**Q:** I treat a successful pushed authorization request as proof the link will go through, and I planned to read the conflicting profile ID from any error. Sound right for Claude linked billing?

**A:** Both assumptions fail for `user_profile_already_linked`, the error that Claude Platform linked billing (beta) returns when the organization or the user profile already has a connection. The pushed authorization request succeeds even when the conflict exists, so you can't catch the error early. It surfaces later, on your redirect URI or from the code exchange.

The error also doesn't name the profile that holds the connection. When the organization is the side that's already linked, look for the customer's **Linked** profile on your [User profiles page](https://platform.claude.com/customers/user-profiles).